A vendor ships a closed tool that a construction-estimating company's agent runs in its sandbox, and the tool only works with the vendor's Claude credentials. Relocating the call isn't possible.

Claude Managed Agents (beta) offers a fallback: adding the vendor to the company's list of trusted organizations. The vendor's access tokens and API keys then work in the company's sandboxes the same way as those of the session's organization, which runs the session.

The risk is serious. Malicious sandbox code can send the company's data to a trusted organization, so only organizations trusted with everything in the sandboxes should be added.

Two kinds of call must move out of the `limited` sandbox regardless: calls that fail with a key from any organization, and calls that trigger a Claude Code routine in another organization, trusted or not. Some organizations, such as those on Claude Platform on AWS, can't use the list.